**`base_url` on a `bedrock` upstream**

On a Claude apps gateway upstream with `provider: bedrock`, `base_url` overrides the bedrock-runtime endpoint that the gateway calls for Amazon Bedrock inference. The override is meant for FIPS or VPC-endpoint deployments. It sits in the upstream's entry in `gateway.yaml`, next to `region` and `auth`. This example targets the FIPS endpoint in `us-east-1`:

```yaml
upstreams:
  - provider: bedrock
    region: us-east-1
    auth: {}
    base_url: https://bedrock-runtime-fips.us-east-1.amazonaws.com
```